**I'm new to this and ended up with two tokens after our Claude Enterprise MCP tunnel setup. What am I supposed to do with them?**

Those are the connect token and the setup token, and protecting both with your secrets-management controls is your organization's job. The connect token authenticates the tunnel client's outbound TLS connection, and you need to replace it in time. The setup token should be revoked once setup is done.

Guard them carefully, because an attacker holding both can add their own certificate authority (CA), run a proxy that Anthropic trusts, and read your requests, OAuth tokens included. Someone with the connect token alone can't read requests but can divert them.

Should you suspect a compromise, your organization is also responsible for notifying its Anthropic account team.